**Work that should happen once, later**

A rollout will finish soon and a cleanup pull request should follow. An upstream change is about to ship and there is work to pick up afterward. You want a reminder later this week. None of these needs a repeating cadence, only a single run at a set timestamp. Claude Code's cloud scheduled tasks, which are in research preview, handle this with a one-off schedule. Keep in mind that the hourly limit on scheduled runs applies to such a run just as it does to the others.